**Q: I've always told coworkers that a Claude Team subscription comes with zero API usage. Someone just said that's wrong. Who's right?**

Your coworker is, as of October 7, 2026. On that date, Claude Max, Ultra, and Team plans began including monthly API credits. The credits are something you claim, and Anthropic's page "API credits for Max, Ultra, and Team plans" explains how to do so. The announcement named only those three plans, so it's accurate to tell people on Max, Ultra, or Team that monthly API credits are part of their plan, but it gives no basis for saying the same about other Claude plans.